Tomás administers his company's Claude Platform workspaces and keeps a hand-written list of which ones send retained data to a storage bucket. The list keeps drifting out of date as colleagues make changes.

He can derive it from the Claude Compliance API instead. When External Storage is attached to a workspace, the activity feed records a `platform_workspace_external_storage_attached` activity:

```
GET /v1/compliance/activities?activity_types[]=platform_workspace_external_storage_attached
```

Every such record has `external_storage_id`, the tagged ID of the External Storage, and `workspace_id`, the workspace it was attached to. Once the attach takes effect, the prompts and completions that Anthropic retains from that workspace go to the storage's bucket. Note the condition: the routing begins when the attach takes effect. Tomás should keep paging until `has_more` is `false`, because a page can hold fewer than `limit` activities while more remain.